An energy trading firm's Claude Enterprise organization already has zero data retention and customer-managed keys. A developer adding upload screening for claude.ai assumes these arrangements need a special branch in his server, and he has stubbed one out.

He can delete the stub. Zero data retention and customer-managed keys don't change how file checks work. File checks are the Inference hooks beta that sends details of a member's upload to the organization's AI security server in a request called a file frame.

The usual flow applies. With **Check files** and **Enforce verdicts** on, outside shadow mode and inside the rollout percentage, Anthropic checks the size limit, reads the sensitivity labels, sends the file frame and waits for `allow` or `deny`. The frame carries the file's content only if **Send file content** is on, whether or not the organization has either arrangement.